# Questions about personal Microsoft accounts in Claude's Microsoft 365 connector

Claude's Free, Pro, Max, and Ultra plans can connect a personal Microsoft account, such as Outlook.com, Hotmail, Live, or MSN, through the Microsoft 365 connector. The connection covers Outlook and OneDrive.

**I wasn't asked which account to connect. What should I look at?**
Make sure you are using Claude on the web. Another possibility is that Microsoft 365 is connected already.

**My work account is connected. How do I change to my personal one?**
Disconnect, then reconnect. Visit claude.ai/customize/connectors/yours and select **Microsoft 365**. Choose **Disconnect**, either on that page or in its three-dot menu, and then connect again. The same steps work in the other direction, from a personal account to a work or school account, on Free, Pro, Max, and Ultra plans.

**Sign-in still fails. Is there anything to try in my browser?**
There are two options. Switch to another browser, or clear your cookies and cache and sign in once more.

**I'm connected, but Claude's search results are missing things. How can I improve them?**
Say more precisely what you are after, and include locations and date ranges. Wording copied exactly from the content also helps. When a request is complex, split it into simpler questions. For instance, replace "What do I have about the kitchen renovation?" with "Search my Outlook inbox for messages from June that contain 'final quote'."